A manufacturing engineer commissioned a new machining centre last month, after the floor map had been approved. It is producing parts, but he cannot find it on the drawing.

He should look beneath the map. The `daily-production-report` skill in Claude for Manufacturing drops nothing silently from its floor schematic. An asset in the data with no machine on the plan is listed, with its figures, under *Not on the floor plan*. A drawn machine with no matching asset is listed under *On the plan, not in the data*.

His machine is a case of layout drift. An asset that appears in the data after the layout was confirmed, and is on neither list, goes under *Not on the floor plan* with *"new since the layout was confirmed"*. The skill does not place it on the map. A changed floor needs a new setup turn, confirmed again.